**Stopping at the earliest of several markers**

If any one of several pieces of text should end a response from Claude on Amazon Bedrock, all of them can go into a single request. What decides the stopping point is which string turns up first in the generated text. Claude Academy's Claude with Amazon Bedrock course shows this in Python by passing two strings to its `chat` helper, the function that sends messages to Claude:

```python
chat(messages, stop_sequences=["5", "3, 4"])
```

Each string in that list is a stop sequence.